**Is the bearer header in my Claude API traffic a bug?**

*After moving to the Anthropic Python SDK 2.0.0, I captured a request and saw my API key sitting in `Authorization`. Did something get misconfigured?*

Nothing is misconfigured. The Anthropic SDK releases that use Claude API version `2026-10-21`, including Python 2.0.0, and the `ant` CLI 2.0.0 put the API key in a bearer header. Earlier releases used `X-Api-Key`.

```text
# Before
X-Api-Key: <key>

# After
Authorization: Bearer <key>
```

The Claude API accepts a key in either header, so authentication at the API works both ways. What needs attention is anything between your client and the API, or inside your program, that still looks for `X-Api-Key`. The Foundry clients are an exception and send their key as `x-api-key`.